At a publishing house, an editor-turned-developer is prototyping a PHP blurb writer with her own personal Claude API key. The key is scoped to the whole organization, and she is unsure how a request made with it says which workspace it belongs to.

It says so in a header. When the Anthropic PHP SDK is used with a personal API key or a service account API key that has organization scope, the workspace ID has to be supplied in the request header named `anthropic-workspace-id`. The SDK has a per-request option for selecting the workspace. Her prototype therefore needs two pieces of information, the key and the ID of the intended workspace. API keys are also not the only way to authenticate: Workload Identity Federation is one of the other options available to the PHP SDK.